Claude is good at looking at other code in a repository to get inspiration for the problem being solved, according to Niklas Gustavsson, Spotify's Chief Architect and VP of Engineering. He listed this as one of the things Spotify found, and he named no model version. The remark came in his Office Hours interview, after Boris Cherny asked whether a monorepo, meaning one very large repository, is a better fit for Claude.